Before a totalVI model is created for CITE-seq data, the AnnData object has to be registered so the RNA counts and the protein matrix can be found. In `citeseq_totalvi.md`, from the scvi-tools skill of Anthropic's Bio-Research plugin, the counts sit in the layer `"counts"` and the proteins under the `obsm` key `"protein_expression"`. Naming a batch column is optional. The call that records these locations is `scvi.model.TOTALVI.setup_anndata`.

```python
scvi.model.TOTALVI.setup_anndata(adata, layer="counts", protein_expression_obsm_key="protein_expression", batch_key="batch")
```